An admin tool that manages Claude Managed Agents agents from PHP may need to change an agent, look through its versions or archive it. In all three cases the agent's ID goes in the same spot, as the leading positional argument. Using the Anthropic PHP SDK at 1.0.0 or later, the methods are `$client->beta->agents->update()`, `$client->beta->agents->versions->list()` and `$client->beta->agents->archive()`.

```php
$agentId = $agent->id;

$updatedAgent = $client->beta->agents->update(
    $agentId,
    version: $agent->version,
    system: 'You are a helpful coding agent. Always write tests.',
);
$versions = $client->beta->agents->versions->list($agentId);
$archived = $client->beta->agents->archive($agentId);
```